**What MCP gave up by routing on headers**

Easier debugging from default logs and little setup in common web frameworks are the two benefits that MCP's header-mirroring design traded away. URL paths usually land in logs without extra work, and Flask, Express, Django and Rails route on them with minimal configuration. Both benefits belong to path-based routing, which SEP-2243 weighed against headers for the Model Context Protocol's Streamable HTTP transport and did not adopt. Created 2026-02-04, the proposal is Final and does not reflect protocol changes made after finalization.